**Q: What replaced mythos preview?**

Claude Mythos 5.2 did. The model ID `claude-mythos-5-2` is the successor to `claude-mythos-preview`, so a request for "mythos preview" should be filled with `claude-mythos-5-2`. The preview model is deprecated, meaning it is due to retire, and its retirement date is still to be announced. That status covers the Claude API, Claude Platform on AWS, Claude Models on Google Cloud (Anthropic managed) and Microsoft Foundry, while Amazon Bedrock and Claude Models on Google Cloud (Google managed) set their own schedules. One condition comes with the successor: `claude-mythos-5-2` is limited to verified organizations. An organization without verification uses Claude Fable 5.2, `claude-fable-5-2`, instead.